**The runbook I'm drafting says "get an Admin API key for the Claude Enterprise parent org, then pull spend for all subsidiaries." Anything wrong with it?**

The first step can't be done. A Claude Enterprise parent organization doesn't appear in Claude Console and carries no Admin API keys, so an Analytics API key is its only path to usage and cost data.

The second step has a condition. With Centralized Management, an API key that has the `read:analytics` scope and is created at the parent organization level can read usage and cost across the parent's child organizations in one report. That report comes through the Usage and Cost Analytics API, which is in beta. The legacy Usage and Cost API isn't available to Claude Enterprise organizations.